A value that your system prompt or a system message says not to reveal should stay out of a conversation summary, while the rule guarding it stays in and anything the user shared may be included. Claude Opus 5.6 and Claude Sonnet 5.6 receive those directions from the default prompt of on-demand compaction, the Claude API beta behind the `compact-2026-09-04` header. They are no guarantee: confidential values can slip in, so keep summaries away from end users. When you write your own prompt, the default is gone, and the same directions need to go into `instructions`.